A screenwriting tool lets writers choose which Claude model drafts their scenes, and its developer wants early acts condensed while the latest pages of dialogue stay exact. The tool calls the Claude API directly, so the question is which choices in the model picker allow this. The feature is keep-tail compaction, which summarizes older turns and sends recent turns verbatim after the summary. On the Claude API's Messages API it is in beta, with header `compact-2026-09-04`, for these models:

- Claude Fable 5.2, Fable 5.1 and Fable 5
- Claude Mythos 5.2, Mythos 5.1, Mythos 5 and Mythos Preview
- Claude Opus 5.6, Opus 5.5, Opus 5, Opus 4.8, Opus 4.7 and Opus 4.6
- Claude Sonnet 5.6, Sonnet 5.5, Sonnet 5 and Sonnet 4.6
- Claude Haiku 5.5

This list of eighteen belongs to the Claude API alone, and cloud platforms have their own lists.